**Saving a reserve review as a skill**

A skill, in Claude Academy's reserve review workflow, is how a working review is kept for reuse. Once the review works for one segment, such as Personal Auto BI, the user asks Claude to save it as a skill. The next quarter's review then follows the same steps across all of the user's lines. This fits because a quarterly reserve review is the same loop every cycle.